**Q: Aren't live chat and email support basically the same problem, just in different windows?**

Not in Tidio's experience with e-commerce support. Marcin Gwizdała, Tidio's CTO, said in Anthropic's customer story that "live chat is used when customers feel the issue is easy—like login problems, system bugs, or discount code failures." Those inquiries need quick responses. Email in e-commerce mostly concerns issues requiring action, he said, such as "I want to return, what should I do?", and these often need to trigger specific business processes. Gwizdała also noted that emails contain multi-paragraph explanations and require more nuanced understanding: "The problems are more complicated and convoluted."